**The Crossword Puzzle Maker plugin shows "Verified" in the Claude marketplace. That refers to Anthropic confirming who the developer is, correct?**

Correct. "Verified" is the developer tier under which Crossword Puzzle Maker is listed, and the marketplace defines it this way: "Verified plugins come from developers whose identity Anthropic has verified." The label is therefore a statement about the identity of the developer behind the plugin. For Crossword Puzzle Maker, which lets you ask Claude for a printable crossword about a topic, a list of words or a person, the developer named on the listing is Pagespool.